**Clicked Attest, got "This control's attestation has a comment that this page no longer shows for your organization." What now?**

Contact your Anthropic account team before doing anything else. On the Security posture page in claude.ai, this message shows up only after you click **Attest** in the dialog box. The attestation itself gives no warning ahead of time, which is why it catches people by surprise.

Three things should be avoided. Do not attempt the save a second time, do not ask another member to attempt it for you, and do not clear the attestation before you have talked to the account team. The message itself asks you to reach the account team before clearing.